Priya manages internal tooling for her organization, and her director has asked a simple question: which plugins did people add on a particular day, and which ones did they actually run? She needs both numbers broken out for each plugin.

The Claude API has an endpoint for this in its beta organization analytics group, called Get Plugin Usage:

```
GET /v1/organizations/analytics/plugins
```

It fits her question because it returns usage per plugin and covers two kinds of activity: installs and invocations, meaning the times a plugin is called. The data is for a given day, which matches the day her director named. The results come with pagination, so they are delivered in pages, and Priya reads through each page to collect the full per-plugin list. The endpoint is in beta.